Suppose a Rust program has printed half of a streamed Claude answer when an API error arrives. No automatic retry follows, because the Claude API Rust SDK doesn't retry a stream after it starts. The program receives the error as `anthropic::StreamError::Event`. To try again, it has to issue another request itself through `client.messages().create_stream(params)`, the method that opens a stream.